# The parts of a Claude Code GitHub Action installation

An installation of the Claude Code GitHub Action, which runs Claude Code inside GitHub Actions workflows, is made of three separate pieces: a GitHub App, an authentication secret, and a workflow file. Manual setup, performed without `/install-github-app`, adds them one at a time. You install the Claude GitHub App from github.com/apps/claude, store the secret in the repository, and copy a workflow into `.github/workflows/`. Tagging `@claude` in an issue or pull request comment then tests the whole arrangement.

The app supplies access to the repository. The action relies on read and write access in three areas. Through Contents, Claude modifies repository files. Through Issues, it responds to issues. Through Pull requests, it creates PRs and pushes changes. The permissions you grant at installation extend beyond these three, because other Claude features use the same app.

The workflow files determine whether the action runs at all. Deleting every workflow in `.github/workflows/` that uses `anthropics/claude-code-action` stops it. In a repository configured through quick setup, the files to find are `claude.yml` and, when the review workflow was selected, `claude-code-review.yml`.

An installation configured with a cloud provider has further pieces, and an uninstall has to cover them as well. The provider secrets should be deleted: examples are `AWS_ROLE_TO_ASSUME`, the `GCP_*` secrets, and the `AZURE_*` secrets. The custom GitHub App should be uninstalled, and its `APP_ID` and `APP_PRIVATE_KEY` secrets removed along with it.